Three cURL commands in a Claude Managed Agents (beta) workflow go without `Content-Type: application/json`: uploading a file, listing a session's files and downloading a file. Their headers are written individually, as in the upload below. Interrupting, getting, listing, deleting and creating sessions or agents work differently, because those commands expand one shared Bash array, `"${HEADERS[@]}"`, which does contain the JSON content type.

```bash
HEADERS=(
  -H "Content-Type: application/json"
  -H "x-api-key: $ANTHROPIC_API_KEY"
  -H "anthropic-version: 2026-10-21"
  -H "anthropic-beta: managed-agents-2026-04-01"
)

# Session call: shared array
curl https://api.anthropic.com/v1/sessions "${HEADERS[@]}"

# File call: headers one by one
curl -X POST https://api.anthropic.com/v1/files \
  -H "x-api-key: $ANTHROPIC_API_KEY" \
  -H "anthropic-version: 2026-10-21" \
  -F "file=@path/to/file.txt"
```